**Q: I'm building a Zoom Team Chat integration with the Zoom plugin for Claude. Is there one fixed rate limit number I should code against?**

No. The team-chat skill in the partner-built Zoom plugin, which lives in Anthropic's knowledge-work-plugins GitHub repository, includes a reference page on rate limits, and it states that Zoom's limits vary by endpoint and by account. A rate limit here means the cap on how many requests Zoom will accept before it throttles you, and that cap can differ between two endpoints your integration calls and between two accounts running the same code. The reference gives no single figure, so hard-coding one threshold would not match what it describes. Instead it tells you what to do once throttling happens: retry with exponential backoff, batch work, and cache list results.